**Q: Checking my understanding of the `assistant-ui/` Managed Agents quickstart: every shell command waits for my approval, and refreshing the page doesn't lose the prompt?**

Correct on both counts. In this spreadsheet-analyst app from Anthropic's claude-quickstarts repository, the bash tool is set to `always_ask`. Each command parks the Claude Managed Agents session and renders an inline Allow/Deny gate, and that gate survives a reload.

Tools also get their own cards in the chat:

- `bash` shows as a terminal.
- `web_search` shows as source cards.
- `edit` shows as a diff.
- `show_chart`, which is executed by the client, shows as a chart.